**Q: The replacement install for our Claude Enterprise MCP tunnel needs a CA that the tunnel has never had. Does that alone mean the old install must go first?**

No. In a certificate option change, you remove the first install before setting up the second only when all three of these conditions are true:

- The second install needs a certificate authority (CA) that isn't on the tunnel yet.
- Another install uses the tunnel's second CA.
- No other install, except added hosts, shares the first install's CA.

Your situation meets the first condition, so check the other two. If either is false, skip early removal. Set up the second install, and remove the first only after the second passes the setup page's tool call test.